**No retry loop after a declined request**

Picture a chat app whose request to the Claude Messages API is declined by a safety classifier. One option is code that catches the refusal and sends a second call to another model. The API can do that work itself: it reruns the request on a second model within the same call and returns one response, which names the model that answered. Claude Platform calls this server-side fallback. It is a beta feature, requested with the `server-side-fallback-2026-07-01` beta.